**Telling teachers which worksheet pack is incomplete**

A lesson-planning product has an agent write worksheets on a self-hosted Claude Managed Agents server. To catch gaps, the developer parses the agent's chat reply for file names and compares them with what was downloaded, which breaks whenever the wording changes.

The server reports storage failures itself. With the Files API, in preview on self-hosted servers, any outputs that the server couldn't store are reported in `session.error` events. After waiting for the outputs to sync and before downloading, the client lists the session's events with that type and with both betas, `managed-agents-2026-04-01` and `self-hosted-files-2026-12-09`. In the Python SDK:

```python
betas = ["managed-agents-2026-04-01", "self-hosted-files-2026-12-09"]
events = client.beta.sessions.events.list(
    session_id, types=["session.error"], betas=betas
)
for event in events.data:
    print(event)
```

The product can then flag the pack instead of delivering it as complete.